Two boundaries decide which log entries Claude can get for a tab in the browser use tool (`browser_toolset_20260801`) on the Claude API. The first is attachment: no entries exist from before your browser automation attached to the tab. The second is the last read: a new call returns only what has built up since then. A tab that was open and busy before attachment can thus yield an empty result despite its earlier traffic. Both boundaries apply to the optional, off-by-default members `read_network` and `read_console`.